`GetMeetingRecordingController()` is the starting point of the quick test that the Zoom plugin suggests for missing raw video in the Windows Meeting SDK. Run after a successful join, it returns an `IMeetingRecordingController*`, on which `StartRawRecording()` is called. The test then obtains an `IZoomSDKVideoSource*` from `rawDataHelper->GetRawdataVideoSourceHelper()` and subscribes to a user's video with `subscribe(userId, Raw_Video_On)`.

```cpp
// After successfully joining meeting
IMeetingRecordingController* recordingCtrl = meetingService->GetMeetingRecordingController();
recordingCtrl->StartRawRecording();

IZoomSDKVideoSource* videoSource = rawDataHelper->GetRawdataVideoSourceHelper();
videoSource->subscribe(userId, Raw_Video_On);
```